Frontend design is the specialty of an AI agent that has a plugin listed in the Claude marketplace. The agent is Magic Patterns, and the characterization of it as an AI agent focused on frontend design comes from the plugin's marketplace listing. Through that plugin, users working in Claude can discuss the agent's designs and iterate on them.